Someone who wants a Claude Desktop chat to produce a Google Doc, Sheet or Slides deck needs a connected Google Drive first. With Drive connected, the user starts a new chat and chooses the format from the Output picker. Creating these three Google file types from that picker was added in Claude Desktop v2.16120.0 on 2026-09-29.